**Answering Slack requests from a doc the team already edits**

Teams that maintain their standing answers in a document can keep editing it in place and have Claude Tag read it before replying. A link alone is not enough: the app storing the file needs an admin-made connection, and that connection's account needs visibility of the file. With both in place, an instruction like this one directs Claude to the runbook:

```text
Answer requests in this channel from the team's triage runbook: <link to the runbook doc>. Read it before answering. If a request isn't covered there, mention <your on-call person's handle> so they can pick it up.
```

It goes in **Channel instructions** on the channel's Configure page.